# Design note: a tool-call timeline for a TypeScript Agent SDK app

**Goal.** Show one row per tool call and fill it in when the result arrives.

**Data source.** Results arrive on `SDKUserMessage` objects that carry a `tool_result` block. We read `tool_use_result`, the tool's structured output object, not the text that was sent to the model. The TypeScript Agent SDK types it as `unknown`, since its shape follows the tool named in the matching `tool_use` block. Each row therefore records the tool name so that it can narrow the value later.

**Rows for the `Agent` tool.** The value is an `AgentOutput`, and we render from it without parsing the `tool_result` text. A `completed` result's `content` isn't always the subagent's report. If the report goes through a `SubagentHandback` tool call, `content` is only a short note about that hand-back. In auto mode on Claude Code v2.1.271 or later, every subagent with a `completed` result reports this way unless it is a fork, and Claude receives the report as a separate message from the subagent.

**Rows for WebFetch and WebSearch.** To deliver a message sent with `priority: "now"`, Claude Code v2.1.287 or later can move one of these calls to the background. We detect that case like this:

```typescript
function isDetached(message: SDKUserMessage): boolean {
  const result = message.tool_use_result as { detachedToolCall?: boolean } | undefined;
  return result?.detachedToolCall === true;
}
```

A value of `{ detachedToolCall: true }` means that the call is still running and that Claude will receive its result on completion. The row is labeled as moved to the background immediately, because a second `tool_result` for the same `tool_use_id` never follows.